An applicant who submits a generic cover letter or resume produced by AI should expect an employer to spot it right away, and material that is spotted so easily does not work. For that reason, whatever a student says about themselves with help from an AI such as Claude needs to stay authentic. This warning comes from "AI in career planning," a Claude Academy lesson in the AI Fluency for Students course.